# How to set up the Linear side of the Claude Managed Agents bridge

These steps cover the Linear OAuth app used by the Linear quickstart in `anthropics/claude-quickstarts`, whose bridge server turns Linear @mentions into Claude Managed Agents sessions.

1. **Confirm that you are a workspace admin.** Linear OAuth apps are admin-only. They live at `linear.app/<your-workspace>/settings/api`, reached in the sidebar through Administration → API and then the OAuth Applications section. If you lack admin rights at your company, the quickstart's setup guide suggests a free personal workspace for testing, which also keeps an experimental agent out of production.

2. **Fill in the Developer URL.** The field is required but cosmetic, a link shown on the consent screen. Any real `https://` URL is fine.

3. **Register the callback URL exactly.** `src/oauth.ts` builds the redirect URI like this and sends it on both the authorize redirect and the token exchange:

   ```
   ${BASE_URL}/oauth/callback
   ```

   Linear rejects the exchange unless this matches the registered callback URL character for character. When ngrok gives you a new URL, change both `.env` and the Linear app.

4. **Use OAuth, not a personal key.** `actor=app` combined with `scope=app:assignable,app:mentionable` creates the app user that shows up in Linear's @-picker. A personal `LINEAR_API_KEY` does not, and the bridge must post back as the app through the OAuth token.

5. **Install your own workspace right after starting the server.** `/oauth/authorize` has no login, so anyone who can reach the server could install the agent in a workspace they administer and run sessions on your Anthropic credentials. While `LINEAR_ALLOWED_ORG_IDS` is unset, only the first workspace to install is served. A later install from a different workspace gets a 403, loses its token to revocation, and has its webhook events ignored. Check that the log line names your workspace.